A folder of files that Claude can open is a way to manage context across chats yourself instead of relying on Claude's memory, where Claude picks what to keep. The folder holds exactly what you put in it. You can share it or take it to another tool. The drawback is upkeep: keeping the folder up to date is your job.